**My app writes taglines and mocks up poster layouts, and randomness from `temperature` kept things fresh. What takes over that job on Claude Sonnet 5?**

Prompting takes over, since Claude Sonnet 5 refuses `temperature` with a 400 error. The replacement depends on which half of your app you mean.

For the taglines, write system-prompt instructions that describe the tone you want and the kind of variety you expect.

For the poster layouts, the recommended method is to make Claude Sonnet 5 propose several options before it builds anything. With `temperature` unavailable, that proposal step is how you get meaningfully different design directions from one run to the next. It also lets your users choose the direction themselves. Swapping in `top_p` or `top_k` will not help, as both trigger the same 400 error on this model.